**Keeping project settings and rules in sparse Claude Code worktrees**

The repository's `.claude/settings.json` and `.claude/rules/` live inside a directory, and a sparse Claude Code worktree contains only root-level files and the directories it was told to check out. For those project files to be present in every such worktree, `.claude` needs its own entry next to the code directories in the `worktree.sparsePaths` array:

```json
{
  "worktree": {
    "sparsePaths": [".claude", "packages/my-app", "shared/utils"]
  }
}
```